**Text objects in Claude Code's vim mode**

Text objects in Claude Code's vim editor mode work with operators like `d` (delete), `c` (change) and `y` (yank). Each comes in an inner form starting with `i` and an around form starting with `a`. `iw`/`aw` cover a word, and `iW`/`aW` a whitespace-delimited WORD. `i"`/`a"` apply to double quotes and `i'`/`a'` to single quotes. `i(`/`a(` target parentheses, `i[`/`a[` brackets, and `i{`/`a{` braces.